**Blocking SSH sessions that run without your server-managed settings**

An organization that delivers server-managed settings can have a remote machine turn away Claude Desktop SSH sessions that fail to load them. Two cases get refused: Claude Code can't fetch the settings, or the session uses another provider. The keys that do this belong in every remote machine's managed settings, meaning its Claude Code MDM policy, or the managed settings file when no policy exists:

```json
{
  "allowedProviders": ["anthropic"],
  "forceRemoteSettingsRefresh": true
}
```

Terminal use of Claude Code on the machine is affected too. One gap remains, because credentials that don't fetch your settings still allow a session to start.